A project-management app has two Claude features: automatic task labels, classified as a non-promptable offering, and a chat assistant, classified as a promptable offering. The labels already run on Claude Platform under one common identity for many customers. To save work, a developer hardcodes the same identity into the chat assistant's requests, reasoning that it is all one product.

Enterprise Frontier Safeguards (EFS) requirements rule this out. A promptable offering's traffic must not be sent under a shared user profile (one profile covering multiple end customers, the company's own customers), even if one product has both kinds of offering.

The fix is to choose the user profile by offering. Label requests can keep the shared profile marked as non-promptable, except for end customers who must be eligible. Chat requests use a single user profile for each end customer, or two if that customer serves Claude to its own customers.